**Sanjay Subramanian of PwC on agentic AI**

Sanjay Subramanian, Anthropic Alliance Leader at PwC, was quoted in Anthropic's February 24, 2026 Cowork announcement. He said: "Three waves have reshaped professional work: productivity tools, cloud and search, and now agentic AI." He added that PwC is partnering with Anthropic "to bring enterprise-grade agents into the office of the CFO."